**Some of our Linux machines use musl and others use glibc. I assume the seccomp helper that comes with Anthropic Sandbox Runtime works on both, right?**

Yes. The Anthropic Sandbox Runtime (srt) package ships `apply-seccomp`, a static binary that has the seccomp BPF (Berkeley Packet Filter) filter compiled in and that srt uses to block Unix socket creation on Linux. That filter is libc-independent, so the binary works with both glibc and musl. What the filter does depend on is the CPU architecture. The package includes builds for x64 and arm64, and srt automatically detects the system's architecture and uses the matching `apply-seccomp` binary.